The Spark plugin gives Claude a set of triage actions, meaning actions that sort and route conversations in an inbox. Claude can archive, pin, snooze, move and label messages, mark them as done, share them with the team, and assign or delegate them. Triage falls under write access in Spark, so it works only where the user has enabled that access.